A CI runner may need to keep its own cloud credential even though the organization has Claude Code sign developers in to the cloud provider with in-app sign-in. The same applies to any other computer that must keep its own credentials. Setting the credential alone has a side effect: without the organization's ID beside it, the computer disregards the Enterprise Admin Console entirely. The admin therefore puts the credential in managed settings that name the organization as well.